**Are the per-run dollar amounts in Anthropic's defect-search results token costs only?**

Mostly they include more. Each run was priced at the list cost of its Claude Managed Agents sessions, which has two parts: tokens, with prompt caching, and session runtime. For Claude Fable 5.2's runs without subagents, runtime came to under 0.2% of a run's cost and was left out.

Cache duration matters as well, because cache writes at the 1-hour duration cost more than 5-minute cache writes. Five Claude Opus 5.5 runs at `high` effort partly used the 1-hour duration, so they were priced only from token counts, at 5-minute cache prices. The cost of an extra check on tool calls, part of the evaluation's safety setup, was also excluded.